**Q: A colleague never connected a Claude account. Can he still ask Claude things in our Slack group DM, and does the trial-style cap I heard about cut him off there?**

That depends on whether your organization restricts who can use Claude Tag. The restriction applies in group DMs too. It's the toggle called **Restrict to roles with Claude Tag access** on Enterprise and **Restrict to your organization** on Team, and it's off by default.

With no restriction, a member who hasn't connected a Claude account can ask Claude in a group DM. The per-member limits you heard about (7 days, $50 of usage or the **Default spend limit** when lower, and 50 sessions) govern such members' one-to-one DMs. They don't apply in a group DM.